**Why a tag key that takes any value can still refuse one**

A tag key that accepts any value in Claude's project tags beta has an exception. Such a key may keep a list of values, and a value archived on that list is rejected when you send it through the Admin API. The remedy is to pick a different value. This `400` error is identified by the code `tag_value_archived`.